"Basic workflows" and "Evaluator optimizer" are two December 2024 recipes from Anthropic in the Claude Cookbook. "Basic workflows" presents three simple multi-LLM workflow patterns, which trade cost or latency for improved performance. "Evaluator optimizer" presents a workflow pattern in which one LLM (large language model) generates and another evaluates in a feedback loop. Both are tagged Agent Patterns, and the second is also tagged Evals.